**Deciding which Claude Code config file is yours**

When both `.claude/.config.json` and `.claude.json` exist in your home directory and Claude Code reports two config files, the one with your setup usually contains `hasCompletedOnboarding` or `mcpServers`. Windows users check by opening the two files and looking. Elsewhere, a count does the job without displaying anything more from the files, and the larger number usually marks the right one. The message provides the command with your own paths:

```text
grep -c -E '"(hasCompletedOnboarding|mcpServers)"' "/home/you/.claude/.config.json" "/home/you/.claude.json"
```